A missing Git repository combined with a client that saw no error points to the worker's start command as one possible cause on a self-hosted Claude Managed Agents server. Look at how your sandbox image launches the worker. If it runs `kubernetes/sandbox/worker.sh` from the release archive, the wrappers are already applied. Otherwise the command should have this form:

```bash
cma-with-egress cma-with-repositories ant beta:worker run ...
```

The piece that performs the clone for a session is `cma-with-repositories`.